**Workspace scoping on Claude Platform on AWS**

A workspace on Claude Platform on AWS is bound to a single AWS region. The binding comes from the endpoint called at creation: a new workspace takes that endpoint's region. One created in `us-west-2`, for example, can be accessed only through the `us-west-2` endpoint. The workspace is also the unit of roll-up for usage, quotas, cost, files, batches, and Skills, and this gives the Claude Console its per-region breakdowns.